**Modes `755` and `644` for organization plugins on Linux**

To let group and others read organization plugins on a Linux device without being able to alter them, assign mode `644` to ordinary files and mode `755` to folders and to any program or script that a plugin runs. Ownership goes to `root` for the plugins folder, its contents, and its parent, `/etc/claude-desktop`. Both folders can be made in a terminal:

```bash
sudo install -d -m 755 /etc/claude-desktop /etc/claude-desktop/org-plugins
```

The second path in that command is the organization plugins directory, which Claude Desktop on 3P uses on Linux in version 18.35363.0 or later.